The first day of every calendar month is when a Claude Platform organization's monthly spend cap resets. API credits included with a Claude Max, Ultra, or Team plan run on another schedule: they refresh with the plan's billing cycle, or monthly when the plan is annual. The cap's reset date and the credits' refresh date can therefore fall on different days.